**Q: My design's GRAVY is above every binder-gauntlet reference, yet its hydrophobic surface is in range. It's alanine-rich, so I assume alanine explains the mismatch?**

That is the explanation the binder-gauntlet back-tests page gives for this pattern. GRAVY (mean hydropathy) and the 7-residue hydropathy window both use the Kyte–Doolittle scale, which counts alanine as hydrophobic. The page's surface measures deliberately exclude alanine and count F/I/L/M/V/W/Y. Helical de novo designs are often alanine-rich, so they can exceed every reference on the sequence numbers while sitting inside the surface range. The page advises reporting both, saying which residues drive the sequence number, and letting a solubility assay or a dedicated aggregation predictor settle the question.